**`autoMode.environment` and `/auto-mode-setup`**

`autoMode.environment` is the Claude Code setting where you define trusted infrastructure for auto mode, the permission mode in which a classifier reviews tool calls instead of prompting you. Its entries tell the classifier which repos, buckets, and domains are trusted. The related command `/auto-mode-setup` generates environment entries for this setting.